Claude's secure form for PINs and API keys was, as of Anthropic's Dec 18, 2026 changelog entry, rolling out on Pro, Max, and Ultra plans and on eligible Team and Enterprise plans. The form works in the built-in browser in Claude Cowork, Claude in Chrome, and the cloud browser, but Team and Enterprise plans don't include the cloud browser.